Switching a Go program from regex tool search to BM25 tool search changes the enum value along with the struct. Each tool-search param in the Anthropic Go SDK has its own `Type` value, and leaving the field out is not an option, because it is a string enum rather than a constant. For BM25, the struct is `ToolSearchToolBm25_20251119Param` and the value is `anthropic.ToolSearchToolBm25_20251119TypeToolSearchToolBm25_20251119`.

```go
&anthropic.ToolSearchToolBm25_20251119Param{Type: anthropic.ToolSearchToolBm25_20251119TypeToolSearchToolBm25_20251119}
```